Students using a language school's course finder see a blank screen while the agent checks placement scores, class times and open seats. The product lead asks for one short line between steps, such as "Checking evening classes", and wants none of the model's reasoning visible. The developer's first idea is to trim Claude's mid-loop reasoning down to a sentence and display that.

On Claude Platform, progress updates are the right fit: they are meant for a status line for users between tool calls, with no reasoning on screen.

The mid-loop reasoning is a different feature, interleaved thinking, in which a model such as Claude Sonnet 5.6 can think about a tool result before its next call. Reading it, by setting `display` to `"summarized"`, yields reasoning, which is exactly what the product lead wants kept off the students' screens.